Getting a user back after a rejected refresh takes a fresh sign-in in which the person approves lasting access once more. How that sign-in begins depends on token storage. Where every device holds its own tokens, the app waits for the user to begin it, since completing it cuts off the tokens held elsewhere. This is the recovery path in the Sign in with Claude beta for a refresh that returns `invalid_grant`: sign in again with offline access.